A maker of warranty-claim triage software is starting from an empty repository and a fresh AWS account. The lead wants the smallest Terraform setup that can manage resources on Claude Platform on AWS.

One step happens outside Terraform: the first workspace is created in the AWS Console. With its ID in hand, the lead writes the block for the Anthropic Terraform provider:

```hcl
provider "anthropic" {
  platform       = "aws"
  aws_region     = "us-west-2"
  aws_account_id = "123456789012"
  workspace_id   = "wrkspc_01AbCdEf23GhIj"
}
```

All four arguments are required, so the block cannot get shorter. Only `platform = "aws"` is copied as written. The other three values are examples, to be replaced with the workspace's AWS region, the company's account ID and the real workspace ID.

The AWS credentials that sign the requests must belong to that account and must carry the IAM policy permissions that Claude Platform on AWS calls for.